How does code that removes a host rule from a Claude Tag Bundle know the removal went through, and for which rule? The Claude Tag API (beta, Claude Enterprise organizations only) answers a request to delete a domain entry, its name for an allow or block rule, with a short confirmation:

```json
{
  "type": "bundle_domain_deleted",
  "bundle_domain_id": "apr_01Tk7mWb4XcQ9dF2yLs8Vn3e"
}
```

The deleted entry's ID is in `bundle_domain_id`, and the `type` that marks the confirmation is `bundle_domain_deleted`.